No manual step is needed to stop collecting answers at a planned time, because a Claude survey runs for the window between the start and end date chosen at creation and then shuts on its own. If the admin wants to finish ahead of schedule, the results page offers a way to close it early. The name entered during setup is for internal use only and is not shown to users. This applies to surveys, the beta feature on Claude Enterprise plans for in-product questions.